**`--release-idle-session-min`**

On the Claude Code self-hosted runner (public beta on Team and Enterprise plans), `--release-idle-session-min <n>` releases a session slot after N minutes of inactivity, once a turn finishes or the session waits for the user's action. The default, `0`, disables it. Its variable, `SELF_HOSTED_RUNNER_SESSION_IDLE_MS`, is in milliseconds. Some sessions don't count as idle, so pair the flag with `--kill-session-after-min`, the wall-clock limit for a session. A finished background task keeps the session busy for at most the `SELF_HOSTED_RUNNER_BG_RESULT_GRACE_MS` window. To delay a release, set `--hold-idle-file`.

```
--release-idle-session-min 30 --kill-session-after-min 480
```